The onboarding notes at a small robotics company tell new hires to switch to `claude-sonnet-4-6` by hand whenever they open Claude Code, because that is the model the team routes through its LLM gateway. The team lead worries that people forget, and that an upgrade could change which model a session opens with.

`ANTHROPIC_DEFAULT_MODEL` handles this. The starting model for new sessions is otherwise built into each Claude Code version and can differ after an upgrade. Setting the variable fixes the model that new sessions start on:

```bash
export ANTHROPIC_DEFAULT_MODEL=claude-sonnet-4-6
```

The variable needs Claude Code v2.1.236 or later, so the lead confirms that every developer runs at least that version. What aliases such as `opus` and `sonnet` resolve to is controlled separately, by the `ANTHROPIC_DEFAULT_*_MODEL` variables.